**Stopping Claude from moving on with flawed work in an Agent Skill**

How can a Skill author keep mistakes from carrying into later steps of a task? In Agent Skills, the instruction packages that Claude loads on Claude Platform, the answer is to place a gate in the workflow. After producing something, Claude checks it. If the check finds errors, Claude fixes them and checks once more, and it continues only when the result passes. Errors get caught early this way, and the quality of the output improves greatly. This arrangement is called a feedback loop, or validation loop, and is summarized as "run validator → fix errors → repeat."